**`BetaSystemMessageParam` across Python and TypeScript**

`BetaSystemMessageParam` is the type for system-role messages in the beta part of the Anthropic Python SDK v2 and TypeScript SDK v1. It alone among the members of `BetaMessageParam` has `clear_at` and `output_config`, and its `content` is optional. `BetaUserMessageParam` and `BetaAssistantMessageParam` lack those two fields, so a user or assistant message cannot carry them.